**Q: My understanding is that if Claude revises a Zoom Canvas draft, I have to go somewhere else to see what changed. Is that how it works?**

No, not according to the Zoom Canvas listing on the Claude marketplace. The listing says that once Zoom Canvas is connected to Claude, you can preview updates right in the chat. It names previewing alongside two other drafting activities: turning ideas into drafts, and refining content based on comments. The listing's own sentence reads, "Turn ideas into drafts, refine content based on comments, and preview updates right in the chat." As described there, the first draft, the comment-driven revision and the preview all belong to the conversation with Claude.